Graduate students in a materials science lab reach Claude from dozens of notebooks and scripts, all pointed at a shared LiteLLM proxy's `/chat/completions` route. Long derivations keep timing out, and the lab's admin has no wish to edit everyone's code.

The cause lies in the route. During thinking, the Claude API holds the stream open with textless events, such as empty `thinking_delta` events, and LiteLLM's OpenAI-format routes drop them. Long thinking can then trip a timeout, even for clients that never show summaries.

The admin can fix it in one place, the proxy's configuration file, by setting `sse_keepalive_ping_interval_seconds` to `15` under `litellm_settings`:

```yaml
litellm_settings:
  sse_keepalive_ping_interval_seconds: 15
```

The other two remedies, raising the client's timeout or switching to LiteLLM's `/v1/messages` route, also work but mean changing the students' scripts.